A regional sales lead wants a message drafted to a coworker, and she wants it to suit how that person likes to be contacted. The memory-management skill in Anthropic's productivity plugin approaches this with progressive disclosure, meaning that a small amount of information is loaded first and the rest only when the task calls for it. Claude is told to load `CLAUDE.md`, the short working-memory file, to parse any request quickly. It goes into the `memory/` directory when it needs full context for execution. The skill illustrates this with a made-up case of drafting an email to "todd" about "the PSR". `CLAUDE.md` identifies Todd as Todd Martinez and PSR as the Pipeline Status Report. His profile, `memory/people/todd-martinez.md`, adds that he prefers Slack and is direct.